**Omitted turns in the Inference hooks `messages` array**

`messages` in an Inference hooks request is not guaranteed to alternate between `user` and `assistant`. The transcript excludes some content, such as Claude's hidden reasoning, and a turn in which every block is excluded is omitted entirely. AI security servers, which Claude Enterprise organizations build to allow or deny requests, therefore have to read each entry's `role` field and can't infer the role from an entry's position in the array.